Kwame administers Claude Desktop for a logistics company whose developers are moving their Azure DevOps clones from SSH to HTTPS. They are doing so because Git over SSH to Azure DevOps will stop working in chats and tasks, with January 4, 2027 as the date to be ready. Reviewing his list of allowed hosts, he finds only the Azure DevOps SSH host.

He has one more entry to add. When the list allows the SSH host for Azure DevOps, the administrator should also allow the host that appears in the repository's `https://` URL. Examples are `dev.azure.com` and `your-org.visualstudio.com`, so Kwame reads the host from his teams' actual URLs.

His company uses Claude Desktop on third-party (3P), where the list is `allowedEgressHosts`. In Claude for Government, the same step applies to **Allowed network hosts** in the admin portal.